Tomasz sells industrial shelving and asks for one pull from Salesforce: a deal, the people attached to it, and further records connected beyond those. The report comes back noting that it took two reads, and he wonders why.

The Salesforce reference for `crm-autopilot`, a skill in Anthropic's small-business plugin, lists arbitrary joins in a single read as something this path cannot do. According to that reference, SOQL, the query language used for these reads, covers parent lookups (contact → account, opportunity → account) and one level of child subquery, such as an opportunity's contact roles:

```sql
SELECT Id, (SELECT ContactId, Role FROM OpportunityContactRoles) FROM Opportunity WHERE Id = ...
```

Anything wider than those shapes is done as two reads, and the skill has Claude's report say so. Tomasz's request went past that limit, which explains the note.